**Briefing: Agent Battle at Code with Claude**

"Agent Battle: Mine the Most Diamonds in 45 Minutes" is a session of Code with Claude that is listed on claude.com. Its listing describes it as a "Head-to-head agent build-off on a shared game harness." In other words, it is a contest in which the people attending each build an agent and compete directly against one another.

The title sets out the goal and the clock: mine the most diamonds, with 45 minutes as the stated time. The shared game harness is the common setup that every entry runs on, so all the agents in the contest play on the same harness.

Participants have two jobs. They build an agent, and they submit runs of that agent. Results are shown to the room as the contest goes on, because scores stream to a leaderboard on the big screen, and a live feed of the game streams there as well.

The listing frames the challenge as a question to attendees: "Can you build the top-performing agent in the room?" The standard is therefore relative. An agent in this session is measured against the other agents built by people in the same room, and the leaderboard is where that comparison appears.